Friends keep telling a novelist either to use AI for everything or to avoid it entirely. Neither answer helps with the manuscript on his desk, where he wants to decide case by case. The Delegation-Diligence loop, taught in Claude Academy's AI Fluency for Creative Work course, is built for that kind of decision. It breaks down when and how to apply AI to creative work.

The Delegation side runs through Problem Awareness, Platform Awareness and Task Delegation, in that order. The Diligence side adds three checks, Creation, Transparency and Deployment, which help him delegate responsibly. Handing work to AI is not the required outcome, because the lesson also builds the ability to know when to step back and not delegate. He can find it in the 10-minute Delegation and Diligence video, which names common pitfalls as well.